Managed Agents and batch processing both sit outside fallback credit, the beta that makes it cheaper to retry a refused Claude request on another model by sending a token from the refusal. For Managed Agents the feature is not available, because it works only on the Messages API. Batch processing is excluded in both directions: it never returns a fallback credit token, and it does not redeem a token that you obtained from some other request.